**Code review: header handling and retention notes in a dreaming client**

The change under review adds dreams to a service built on Claude Managed Agents. A dream is a research preview job on the Claude API that reads a memory store and past session transcripts, then writes a reorganized store. The service sends its own HTTP requests and defines this in Python:

```python
# One beta value, reused for dream, session and memory store requests
BETA_VALUE = "managed-agents-2026-04-01"

# Note: session transcripts disappear after the dream ends
```

**Comment 1, on `BETA_VALUE`.** This constant fits session calls. It won't unlock dream endpoints by itself, since those require `dreaming-2026-04-21`. Memory store calls use a third value, `agent-memory-2026-07-22`. Choose the value by call type:

```python
BETA_BY_CALL = {
    "dream": "dreaming-2026-04-21",
    "session": "managed-agents-2026-04-01",
    "memory_store": "agent-memory-2026-07-22",
}
```

For background, a beta header gives access to experimental features and new model capabilities ahead of their arrival in the standard API. The required headers listed for dreams are `managed-agents-2026-04-01` and `dreaming-2026-04-21`.

**Comment 2, on the retention note.** The comment about transcripts is wrong and should be removed. Sessions hold state, and a transcript persists until someone deletes it. A dream never deletes or modifies its inputs. Dreams are also not eligible for zero data retention (ZDR), apart from self-hosted Managed Agents under Legacy ZDR, so the code's notes should not suggest that transcripts vanish automatically.